**Python `tools` list containing `advisor`, `web_search` and `run_bash`**

This Python definition for the Claude Messages API places the beta advisor tool between a server-side search tool and a custom client-side tool. The `advisor_20260301` entry names `claude-opus-5-6` as the advisor model, which the executor model can consult mid-generation. Web search is limited by `max_uses` of 5, and `run_bash` accepts a string `command`.

```python
tools = [
    {
        "type": "web_search_20250305",
        "name": "web_search",
        "max_uses": 5,
    },
    {
        "type": "advisor_20260301",
        "name": "advisor",
        "model": "claude-opus-5-6",
    },
    {
        "name": "run_bash",
        "description": "Run a bash command",
        "input_schema": {
            "type": "object",
            "properties": {"command": {"type": "string"}},
        },
    },
]
```